Ideas for future studies can come from analyses that a trial was never powered for and that receive no multiplicity adjustment, provided they are read cautiously because false positives are a risk. Examples include exploratory endpoints, Pearson or Spearman biomarker-efficacy correlations with scatter plots, subgroups examined after the fact and labeled post-hoc, and responder analyses. Dose-response work on efficacy and safety applies when several dose levels exist, and trajectories over time use repeated-measures mixed models or growth curves. The clinical-trial-protocol skill in Anthropic's anthropics/healthcare repository groups all of these under Section 9.4.9.